Mei, a contractor on Windows, stored Claude Code policy in her own user's part of the registry. It works in her Windows terminal but not in her WSL shell.

The HKCU registry, the `Settings` value under `HKCU\SOFTWARE\Policies\ClaudeCode`, is the lowest-ranked source of Claude Code managed settings. It is a source on Windows. On WSL it becomes one only when two things hold: the HKLM registry or the Windows managed settings file turns `wslInheritsWindowsSettings` on, and the HKCU value also sets that key. Mei setting it in HKCU alone isn't enough.

Even where HKCU is available, Claude Code selects it only when no admin document, meaning policy from remote settings, MDM or OS-level policy, or managed settings files, is present above it, and no host-supplied parent settings supply a restrictive key.